**Plotting single-cell QC results in a custom workflow**

To see filtering thresholds, a custom single-cell RNA-seq workflow calls `plot_filtering_thresholds(adata, outlier_masks, thresholds, output_path)`. Comprehensive QC plots come from `plot_qc_distributions(adata, output_path, title)`, and plots of the data after filtering come from `plot_qc_after_filtering(adata, output_path)`. The module holding these three visualization functions is `qc_plotting.py`, included in the single-cell-rna-qc skill of the Bio-Research plugin in Anthropic's anthropics/knowledge-work-plugins repository.